**When word matching pulls up the wrong passage**

An analyst asks her company's Claude-based report assistant, "How many bugs did engineers fix this year?" The home-made lookup behind it matches words literally. It returns a chunk from the medical part of the report because that chunk contains the word "bug". The software chunk, which is worded in terms of "infection vectors", is passed over.

Semantic search addresses this mismatch in a RAG (retrieval-augmented generation) pipeline, where chunks of a document are selected and placed in the prompt. Traditional keyword-based search depends on the words themselves. Semantic search instead converts the question and each chunk into text embeddings, numerical representations of meaning, so it can find conceptually related content even when the exact words don't match. The embeddings come from a specialized embedding model rather than from Claude. On Vertex AI, the Claude Academy course uses `text-embedding-005`.